# Exercises: roles, responses and who to call with an EFS bucket

These scenarios concern an Amazon S3 bucket deployed from the CloudFormation template for Enterprise Frontier Safeguards (EFS).

**1. A team finds seven roles in its stack and doubts that all are in use. Is something wrong?**

No. Every stack contains all seven roles, so that a later decision about what the bucket keeps requires no update. The same reasoning explains six statements that Anthropic did not use when the template was written: `DescribeBucketKey`, `ReadBucketTags`, `ReadIntelligentTieringConfiguration`, `ListInventoryReports`, `ReadInventoryManifests` and `ListUnfinishedMultipartUploads`.

**2. Could one of those roles overwrite a response to a review case?**

It could not. Roles can read responses, but no role can write, change or delete them.

**3. An analyst can already read review files and must now submit responses. What changes?**

Only the analyst's own IAM policy changes. Reading took `s3:GetObject` under the transcript and review folders, `s3:ListBucket` restricted by an `s3:prefix` condition, and `kms:Decrypt`. Writing adds `s3:PutObject` on `review-responses/*` and `kms:GenerateDataKey`. Earlier versions would need `s3:GetObjectVersion` and `s3:ListBucketVersions` with the same limits. Grant nothing on other folders, because the key also encrypts retained data.

**4. The analyst encrypts a response with a departmental KMS key. What happens?**

Anthropic cannot read it. Responses must be written with the bucket's default encryption.

**5. The bucket's owner got its `OrganizationId` from a vendor that offers Claude to customers. Who tests the setup?**

The vendor does. It registers the bucket and presses "Test setup". The owner gives it the AWS account ID, bucket name and region before deploying, reports back afterwards, and turns to the vendor wherever the template points to the Claude Console or to Anthropic.